The Google Sheets output spec of the tabular-review skill (corporate-legal plugin, Anthropic's claude-for-legal repository) ranks three ways of writing the spreadsheet. First is a connected `gdrive` or `gsheets` MCP (Model Context Protocol) server with write/create capability. Second is the Google Sheets API via ADC, the credentials from gcloud's application-default login. Third is a fallback: CSV files that the user imports manually, plus a `format-instructions.md` file for applying the color coding and data validation by hand. Claude is told to check write access first and fall back gracefully.